A developer of a math-proof checker has confirmed that a high-tier Claude model at medium effort meets the quality bar. He wants to know whether a smaller model could do the job for less, and which setting to try first.

The model × effort cost walk, an eval-driven search on the Claude API, gives the order. His confirmed setup is the incumbent, whose cost caps later probes. Step down to the mid tier at low effort. If that fails, step right to the mid tier at medium, provided it projects under the incumbent's cost.

A replay of a measured frontier-hard migration follows this path. The real program never fired the mid-tier low cell, though it projected cheaper than the cells it ran. It did run mid-tier medium, which cost less than the incumbent but failed badly. A cheaper price alone does not displace the incumbent.